Whether a team can upload Plugins by API depends on what kind of organization it has. A Claude Platform (Claude Console) organization cannot, and an organization with HIPAA readiness enabled cannot either. Access is limited to Claude Enterprise organizations. This restriction covers the whole Claude Plugins API, so it applies to Create Plugin, the `POST /v1/organizations/plugins` call that creates an organization-owned Plugin with its first version.